Up to 20 is the number of existing public Slack channels that Claude joins when automatic joining by channel name is set for incident work. This applies to Claude Tag on-call on the Team and Enterprise plans, and it happens when the person entering the setting at `claude.ai/oncall` is an Owner. A matching channel that was left out can get Claude through `/invite @Claude` typed in that channel. The setting that triggers these joins is the channel-name prefix, like `incident-`.